Pinning model versions means telling Claude Code which specific model deployments to use on Microsoft Foundry, through variables such as `ANTHROPIC_DEFAULT_OPUS_MODEL` set to a deployment name. Anyone deploying Claude Code on Microsoft Foundry to multiple users should do this before the rollout. Without pinning, aliases such as `sonnet` and `opus` resolve to Claude Code's built-in default for Microsoft Foundry, which can lag the newest release and may not yet be available in the account.